**`BetaDeletedMessageBatch`**

`BetaDeletedMessageBatch` is the object that the Claude API's Delete a Message Batch endpoint returns, according to the beta API reference. It is the response to `DELETE /v1/messages/batches/{message_batch_id}`, a call that works only for batches that have finished processing. In the example 200 response, `id` and `message_batch_id` carry the same batch ID, and `type` is `message_batch_deleted`:

```json
{
  "id": "msgbatch_013Zva2CMHLNnXjNJJKqJ2EF",
  "message_batch_id": "msgbatch_013Zva2CMHLNnXjNJJKqJ2EF",
  "type": "message_batch_deleted"
}
```